**Q: How should I handle earlier thinking blocks so that my Claude conversation keeps getting prompt cache hits?**

A: Return them unchanged. A thinking block that the receiving model can read, passed back exactly as you got it, leaves the Claude prompt cache intact.

The risk is a block that isn't preserved on a given request. The Claude API drops such a block, and on that request the cached prefix differs from the block's position onward. This invalidates the messages cache, while cached tool definitions and the cached system prompt remain valid. Because the change starts where the dropped block sat, a drop early in the conversation affects more of the history than a recent one.